What a user typed to an Office agent, and in which document, reaches a custom OpenTelemetry collector in either deployment mode: Claude.ai Enterprise, or direct provider (Bedrock, Vertex AI, gateway). The prompt, cut at 4000 characters, is `user.message`, and the document's address is `document.url`; each is tagged [content] as user-generated data. The client environment shows as PC, Mac, OfficeOnline, iOS, Android or Universal in `office.platform`, with the build number in `office.version`. The user's chosen model is `agent.selected_model`, and an opaque session identifier is `session.id`. All of these live on the root span, `agent.query`.